`SEEN` is one of the `event` values accepted by the Glean endpoint `/rest/api/v1/feedback`, which reports actions on search results. It marks an impression only, without saying whether the result was useful. The API reference of the enterprise-search skill, in Anthropic's claude-tag-plugins repository, describes `SEEN` as usually unnecessary, because backends record impressions at search time.